A logistics startup prototyped its shipment-tracking assistant on the Claude API with the model name `claude-opus-4-8`. Now the team is moving the assistant to Amazon Bedrock, and a developer is about to copy that string into the new deployment unchanged.

Claude Opus 4.8 goes by different model IDs on Bedrock, and the right one depends on which Bedrock platform the code targets:

| Platform | Model ID |
| :---- | :---- |
| Amazon Bedrock | `anthropic.claude-opus-4-8` |
| Amazon Bedrock (bedrock-runtime) | `global.anthropic.claude-opus-4-8` |

The first adds the prefix `anthropic.` to the Claude API ID, and the bedrock-runtime ID carries the longer prefix `global.anthropic.`. The developer should check whether the assistant calls Amazon Bedrock or Amazon Bedrock (bedrock-runtime), then set the matching string. The bare `claude-opus-4-8` is the ID for the Claude API and for other platforms, including Claude Platform on AWS.